While planning a rollout to forty engineers, a platform administrator named Samuel assumed everyone would simply work with whichever model Claude Code starts on. A colleague warns him that this may not hold for their company.

The company has Zero Data Retention (ZDR) for Claude Code on Claude for Enterprise, so prompts and responses aren't stored after the response, with exceptions for law and misuse. Claude Opus 5.6, the default model on most plans, is a Covered Model. It requires data retention unless two conditions are met: Anthropic confirms that the organization is eligible to use Opus 5.6 under ZDR for its own internal use, and the organization accepts any required terms. Samuel can check eligibility by contacting the Anthropic account team. In the meantime, his engineers can run `/model claude-opus-5-5` to use Opus 5.5.